`output_format` is the `ClaudeAgentOptions` field that configures structured output validation in the Python Agent SDK. It takes a `dict` in the `OutputFormat` shape, which has two required fields. `type` must be `"json_schema"`, and `schema` holds the JSON Schema definition that the output is validated against.

```python
from claude_agent_sdk import ClaudeAgentOptions

options = ClaudeAgentOptions(
    output_format={
        "type": "json_schema",
        "schema": {
            "type": "object",
            "properties": {"summary": {"type": "string"}},
        },
    },
)
```